`vertex.WithGoogleAuth()` is how the Anthropic Go SDK calls Claude Models on Google Cloud (Google managed), and `vertex::Client` does that job in the Anthropic Rust SDK. Each language has two install commands. Go fetches the SDK and its `vertex` package:

```bash
go get github.com/anthropics/anthropic-sdk-go/v2
go get github.com/anthropics/anthropic-sdk-go/v2/vertex
```

Rust enables the `vertex` feature of `anthropic` and adds `tokio` with two features:

```bash
cargo add anthropic --features vertex
cargo add tokio --features macros,rt-multi-thread
```